`references/output.md` is the first file that Anthropic's `k12-lesson-plan-creation` skill tells Claude to read in Step 5a, the start of its output step, and Claude is to read it in full. The file holds the hard requirements for the content of every document in the lesson package. They cover five areas: brevity, everything matches, reading level and workload, sentence supports, and integrity.